**`thinking_delta`**

`thinking_delta` (`ThinkingDelta`) is a delta type in the `content_block_delta` events of a Claude Messages API stream. Its `thinking` field is a string with incremental thinking text for the content block. Concatenating the `thinking` values of successive `thinking_delta` events produces the block's full `thinking` value. These two deltas assemble to `First, add the numbers.`:

```json
{"type": "thinking_delta", "thinking": "First, add "}
{"type": "thinking_delta", "thinking": "the numbers."}
```